**Reference: SDK clients for the two Claude offerings on Google Cloud**

Each Anthropic SDK uses a different client for Claude Models on Google Cloud (Google managed) and for Claude Models on Google Cloud (Anthropic managed). Migrating to the Anthropic managed offering means changing the code that imports and creates the client.

| Language | Google managed | Anthropic managed |
|---|---|---|
| Python | `AnthropicVertex` | `AnthropicGoogleCloud` |
| C# | `AnthropicVertexClient` | `AnthropicGoogleCloudClient` |
| Go | `vertex.WithGoogleAuth()` | `googlecloud.NewClient()` |
| Java | `VertexBackend` | `GoogleCloudBackend` |
| PHP | `Anthropic\Vertex\Client` | `Anthropic\GoogleCloud\Client` |
| Ruby | `Anthropic::VertexClient` | `Anthropic::GoogleCloudClient` |
| Rust | `vertex::ClientBuilder` | `google_cloud::Client` |

In Python, the line `from anthropic import AnthropicVertex` gives way to `from anthropic import AnthropicGoogleCloud`. The call `AnthropicVertex(project_id=project_id, region=region)` becomes `AnthropicGoogleCloud()`, with no arguments, because the new client reads your project and workspace ID from environment variables.

Swapping the client is the fourth of six migration steps:

1. Complete account setup.
2. Grant `roles/claude.user` to every identity that calls the offering, and set the project and workspace ID as environment variables.
3. Install the SDK package that provides the new client.
4. Replace the import and the client.
5. Check model IDs and features.
6. Run a test request, then run your own code.

After the swap, SDK Messages API calls need no edits beyond model IDs and features. Requests made with cURL have no client to replace, so their URL, headers, and body all have to be updated.